**Q: Our Compliance API export has `review_level: "medium"` on one Claude Code Review event and no `review_level` at all on another. What do the values mean, and does a missing one mean reviews are off?**

A missing value doesn't mean that. In the `claude_code_review_config_updated` activity from `GET /v1/compliance/activities`, `review_level` reports the level set for the organization's code reviews: "low" is Quick, "medium" is Standard and "high" is Deep. When no level is set, the field is absent and the default level, Standard, applies. Whether review is on at all is reported separately by `enabled`.

The organization's level is used by repositories that don't have a level of their own.